An engineer choosing a model for long financial calculations finds that every candidate passes her short test questions, so she can't tell them apart. The startup Kepler met the same result. As Anthropic's April 30, 2026 article reports, Kepler benchmarked all frontier models and found them comparable on straightforward queries. The gap appeared on long, multi-step plans with interdependencies, where all but Claude started taking shortcuts or losing track of constraints by the fourth or fifth step. "On our workloads, Claude was the model that consistently held the plan together," said CEO Vinoo Ganesh. "Other models would start strong and then quietly drop a constraint by step five." The finding is Kepler's own, on its workloads. The article doesn't name the benchmarked Claude version, though Kepler's pipeline used Opus 4.7 and Sonnet 4.6.